**MSIX install on Windows versions before Windows 11**

The MSIX install of Claude Desktop needs care on Windows versions before Windows 11 (build 22000), for example Windows 10, when preparing a migration from a cloud provider to Claude Enterprise. Update Claude in place on those computers. Uninstalling or resetting the app can delete the Claude (third-party) data, which is the data of Claude Desktop as it runs on the cloud provider.